A QA engineer built a home-made harness in which Claude tests a point-of-sale app on a virtual desktop. The harness carries out the model's computer use actions, but nobody ever wrote code for zooming. She is now moving it from Claude Haiku 4.5 to Claude Haiku 5.5.

Claude Haiku 5.5 supports computer use through the `computer_toolset_20260801` toolset, which is declared in the `tools` array of a Messages API request. Zoom is on by default in that toolset, so a bare declaration enables something that her environment does not implement. She should switch zoom off by adding a `configs` setting:

```json
{
  "type": "computer_toolset_20260801",
  "configs": { "zoom": { "enabled": false } }
}
```

If her team later implements zoom in the harness, the setting is no longer needed, and the plain entry `{"type": "computer_toolset_20260801"}` leaves zoom enabled by default.